`match.audience` is an optional String attribute of the `anthropic_federation_rule` resource in the Anthropic Terraform provider. It is compared exactly with the `aud` (audience) claim of the verified JWT, and when that claim is an array, any element may supply the match. Leaving the attribute out does not switch off the audience check: the token's `aud` must still equal Anthropic's expected audience for the issuer. Setting the attribute overrides that default.